A security-minded admin at a design studio wanted a person to approve any terminal command that slipped through without being checked. The studio deploys Claude Desktop on 3P, with Microsoft Foundry as the third-party inference provider.

In Claude Desktop 19.39161.1 or later, Manual mode sessions in the Claude tab ask the provider to review shell commands. Sometimes a command gets no verdict, and then the `builtinToolPolicy` key decides. By default the command runs, although Claude can refuse it when the request's content prevented the review, for example because the request was too long. To get the approval step he wants, the admin sets `Bash` to `"ask"` in `builtinToolPolicy`, and Claude then asks the user before running an unreviewed command. A command that the review flags is a different case: it doesn't run, and Claude doesn't ask.